The Claude Team plan for scientists has an eligibility rule about who may apply: the applicant must be a principal investigator, or hold an equivalent role, at an academic or nonprofit research institution. Verification comes first. After the applicant is verified, that person can add the researchers in their lab. Anthropic stated these terms in its Aug 27, 2026 announcement of the plan.